**Shortening a text-only message**

When a message sent to the Claude Messages API consists of just one piece of text, the full block structure can be skipped. The long form spells out an array with one typed block:

```json
{"role": "user", "content": [{"type": "text", "text": "Hello, Claude"}]}
```

Replacing that array with the bare string `"Hello, Claude"` means the same thing, because a string stands for a single `"text"` block. Both shapes, the string and the array of typed content blocks, are valid values for a message's `content` field.